**We run a long agent loop with prompt caching and tool result clearing. I'd hate to lose the cache just to drop a tiny amount of text. Is there a knob for that?**

Use `clear_at_least`. In the Claude API's context editing beta (header `context-management-2025-06-27`), the `clear_tool_uses_20250919` strategy invalidates cached prompt prefixes each time it removes content, and each removal brings cache write costs. A clearing should therefore free enough tokens to justify that cost. The optional `clear_at_least` parameter sets a floor on the number of tokens removed per clearing. This Python argument to `client.beta.messages.create` sets the floor at 5,000 input tokens:

```python
context_management={
    "edits": [
        {
            "type": "clear_tool_uses_20250919",
            "clear_at_least": {"type": "input_tokens", "value": 5000},
        }
    ]
},
```